A credit to accumulated depreciation/amortization, paired with a debit to depreciation/amortization expense split by department or cost center, is the usual way to record a period's depreciation. The pattern applies to tangible assets and to intangible ones. It is the typical fixed asset depreciation entry given by `journal-entry-prep`, the skill in Anthropic's Finance & Accounting plugin that helps prepare journal entries for month-end close.